**Teammate's Rust branch runs `cargo add opentelemetry` with no version. OK for Claude tracing?**

*The branch also adds `anthropic` with no features.*

Both commands need fixing. For OpenTelemetry tracing, the Anthropic Rust SDK is added with a Cargo feature whose name carries a version, `opentelemetry-0_33`, and the OpenTelemetry crates have to match the version in that name, 0.33. An application that doesn't use the OpenTelemetry SDK yet adds three crates, each at `@0.33`, and they include a console exporter for printing spans:

```bash
cargo add anthropic --features opentelemetry-0_33
cargo add opentelemetry@0.33 opentelemetry_sdk@0.33 opentelemetry-stdout@0.33
```

Watch the spelling when you edit the branch: `opentelemetry_sdk` uses an underscore, while `opentelemetry-stdout` uses a hyphen.